**A session cookie gets stripped from a plugin download**

Dan publishes Claude Code plugins for a design agency, and his file server recognizes clients by a session cookie. He added that cookie to the plugin's catalog listing, but the server never sees it.

Claude Code filters the headers of every plugin entry in `marketplace.json`. It drops request-routing and client-identity names such as `Host`, `Cookie`, and `X-Forwarded-*`. The filter covers both the entry's `headers` field and the output of its `headersHelper`, a command that prints headers as a JSON object, so generating the cookie in a script doesn't get it through. Authentication names such as `Authorization` are kept.

Dan should have the server accept a token and send it this way:

```json
{"Authorization": "Bearer eyJhbGciOiJSUzI1NiJ9"}
```

Setting `headers` or `headersHelper` on a plugin entry requires Claude Code v2.1.238 or later.